`Marketplace name cannot contain control or bidirectional-formatting characters` is a Claude Code error about the `name` of a plugin marketplace. It is reported when that name includes a control character or a bidirectional-formatting character. This error comes in addition to the impersonation error, `Marketplace name impersonates an official Anthropic/Claude marketplace`, rather than replacing it.